**Q: All I have is an employee's email address, and I need to change their role in Claude Enterprise. What's the sequence of calls?**

Find the member first, then update them. In the Admin API, `GET /v1/organizations/users` both lists a Claude Enterprise organization's members and looks one up by email address. Once you know the ID, `GET /v1/organizations/users/{user_id}` reads that one member. Both reads need an Enterprise Admin API key with `read:members`.

The role change is `POST /v1/organizations/users/{user_id}`, which needs `write:members`. The API can assign only two roles: `user` (a standard member) and `managed` (permissions come from custom roles attached to the member's groups). Assigning `managed` also requires `write:rbac_groups`. Members who hold `owner`, `membership_admin` or `primary_owner` cannot be modified through the API; those roles are assigned in claude.ai organization settings.